Marisol runs the finances for a small catering business, and a supplier's invoice has landed that doesn't match her memory of the month. Her partner wants to pay it and move on. Marisol would rather know what really took place before any money leaves the account.

She finds a plugin in the Claude marketplace on claude.com called "What If the Detective Built This." The listing credits it to an author named Lex, and it states the plugin's purpose in its opening words: "Find out what actually happened before anyone acts." That ordering is what she wants, with the facts established first and the decision made afterward. The listing page has an "Add to Claude" button for adding it.